**Q: Help! IT upgraded my PC in place from Windows 10 to Windows 11, and my old chats and tasks have vanished from Claude Desktop on third-party (3P). Are they gone for good?**

They may still be on disk. With the MSIX installer, data from before the upgrade can still be in this folder:

```
%LOCALAPPDATA%\Packages\Claude_pzs8sxrjxfjjc\LocalCache\Local\Claude-3p\
```

After the upgrade, the app uses `%LOCALAPPDATA%\Claude-3p\` and doesn't read that folder, so earlier chats, tasks, and settings can be missing from the app.

Back up that folder before anyone uninstalls or resets the MSIX package, because either action can delete its data. For the remaining machines, IT should back up each user's data before upgrading a Windows 10 device in place.